A songwriter named Dev keeps a notebook of lines he likes and lines he rejects, hoping a pattern will eventually show itself. So far the notebook is a pile of examples with no rule behind it.

What Dev lacks is taught in the Claude Academy course "AI Fluency for Creative Work" as the inner loop of Description and Discernment. The loop has two moves. First, you articulate what you do, how you do it, and how you work. Second, you use that articulation to create explicit standards to evaluate work against. For Dev, the first move means writing down the kind of songs he makes, the way a song gets built, and his working habits. The second means turning those statements into criteria that he can hold a new lyric up to.